Priya wrote a Claude Code mod, a plugin whose JavaScript draws a pane that counts code reviews. On her laptop the count survives restarts. When a teammate runs the mod in an Anthropic-hosted cloud session, the saved number isn't there, and her arithmetic breaks.

The mod keeps the count in `$.store`, the key-value store for values that should last between sessions. In an Anthropic-hosted cloud environment, Claude Code saves `$.store` on the session's VM. A key that the mod saved only on another machine or VM doesn't exist there, so `$.store.get` resolves to `undefined`.

The fix is to give every stored value a default at the point where it's read:

```javascript
const saved = Number((await $.store.get('count')) ?? 0)
```

With `?? 0`, the cloud session starts counting from zero instead of working with `undefined`.